**My stored Claude history is messy: one thinking block was truncated by `max_tokens`, and some assistant turns have no thinking at all. Must I clean it up first?**

Both cases can go to the Claude API as they are, with conditions. A thinking block cut short by `max_tokens` is accepted provided a `user` message comes after it, whereas a request that ends on a thinking block returns a 400 error. With adaptive thinking, an assistant message lacking a thinking block is valid, even when that history came from a model or setting that didn't think.

Filling in blanks achieves nothing either. If you write your own text into an empty thinking block, the API ignores it.